The chat example for Linux, found in the Video SDK skill of the partner-built Zoom plugin for Claude in the anthropics/knowledge-work-plugins repository, describes when to use chat. It names three needs that chat serves: bot commands, status updates, and a control channel for media pipelines. The example frames this as a pattern for situations where chat is a lightweight control or status channel placed around a media workflow.